`response.usage()` is where the Claude Java SDK reports prompt caching activity for a Claude API call. Two of its methods serve to verify cache hits. `cacheCreationInputTokens()` gives the input tokens involved in creating the cache, and `cacheReadInputTokens()` gives the input tokens read from it. Print both after a request that uses `CacheControlEphemeral`, the SDK's cache control marker.

```java
Message response = client.messages().create(params);
System.out.println("created: " + response.usage().cacheCreationInputTokens());
System.out.println("read: " + response.usage().cacheReadInputTokens());
```